Counting rows in a bakery chain's ordering-agent database, a developer finds one small entry per model answer. Nobody uses them, so she considers a nightly SQL job to clear them out.

Those entries are the model-reply records of self-hosted Claude Managed Agents, which let an administrator find the session behind a reply. A setting does the cleanup: give `store.model_request_retention_days` the value `0`. The server stops writing the records and permanently deletes the existing ones from the database, usually within 2 hours of the last restart.

She should weigh two consequences first. With the records gone, the server can't find the session behind a reply. Database backups also keep their copies. The order of steps matters too: an earlier release fails to start with the setting, so she upgrades every server to the latest release, sets the value, and then restarts the servers.